Omar, a support team lead, has a routine in a Slack channel where Claude posts a summary without being asked each time. He notices that it never draws on his inbox, although Claude uses his email when he asks for something directly in the same channel.

That difference is by design in Claude Tag. His email is a personal connector, a tool added to his own claude.ai account, and Claude uses it only for requests Omar makes himself. Routines, and any other work Claude starts on its own in a channel, use the channel's own access and never a user's personal connectors.

When Omar wants something drawn from his inbox, he posts the request himself. What the routine can reach depends on the channel's access, such as the Claude Tag connectors an admin attached to that channel.